A marketing agency keeps its brand-style workflows as uploaded packages for Claude. A developer writes a nightly job that pulls down the content of each version for an archive, then points it at the agency's Microsoft Foundry deployment. The download step doesn't work.

The packages are Agent Skills, bundles of instructions and optional resources that Claude uses when relevant. The job calls the skill version download endpoint:

```
GET /v1/skills/{skill_id}/versions/{version}/content
```

That endpoint is not supported on Microsoft Foundry. Skills themselves remain available there through the Messages API, for all models, on Hosted on Anthropic deployments only. Changing the `skill_id` or `version` will not fix the job, so the developer should remove this call from the Foundry path and archive the agency's own copies of the Skill files.